**Putting a person's words into the request**

Odette is building a C# kiosk app for a botanical garden, where visitors type questions about the plants. She has the visitor's text and needs to know where it belongs in a request to Claude.

With the Anthropic SDK for C# (NuGet package `Anthropic`, official from version 10), she wraps the text in a `UserMessageParam`, which represents a user message. That object goes into the `Messages` list of `MessageCreateParams`, the object describing the whole request:

```csharp
using Anthropic;
using Anthropic.Models.Messages;

AnthropicClient client = new();

MessageCreateParams parameters = new()
{
    MaxTokens = 1024,
    Messages = [new UserMessageParam("Hello, Claude")],
    Model = Model.ClaudeOpus5_6,
};

var message = await client.Messages.Create(parameters);
```

The string passed to the `UserMessageParam` constructor is the message text. Odette passes the visitor's question in place of "Hello, Claude".